A data engineer has just joined a logistics company whose pipelines run on Apache Airflow. She already works with Claude and wonders whether an add-on exists for this stack, covering pipeline writing, failures and deployments in one place.

The Claude plugin marketplace lists one called Astronomer Data Agents, at claude.com/marketplace/plugins/astronomer-data-agents. The listing describes it as "A comprehensive data engineering toolkit for Apache Airflow and Astronomer." Its one-line summary names the work it targets: "author DAGs, debug failures, trace lineage, profile tables, migrate 2→3, manage deployments". A DAG is the definition of an Airflow pipeline, and "2→3" refers to moving from Airflow 2 to Airflow 3.

Because the toolkit is aimed at Airflow and Astronomer, it matches what her company runs. She can open that marketplace page and compare the listed capabilities with the tasks her team handles.